Merges at a payments company slowed sometime after lunch, and the build engineer on duty wants to know what was different about that stretch of the day.

The third first check in the On-Call Kit's fictional example merge-queue reference, in Anthropic's anthropics/oncall-kit repository, is the timeline. It asks what changed in the incident window and names four kinds of change to look for: pipeline-definition merges, CI-infrastructure deploys, flag ramps and runner capacity events. The reference says where to find them:

```
(sources: {{deploys}}, {{flags}}, {{code}})
```

These are capability placeholders, which the kit's generated `STACK.md` file maps to the tools a team has connected. The reference's first checks run in order and stop when the timeline explains the symptom, so if one of those changes accounts for the slowdown, the engineer can stop checking there.